**Can design-space-explore work from exported CAD files if I don't have Fusion running?**

No. The design-space-explore skill in the Claude for Manufacturing plugin requires Autodesk Fusion on the desktop, with the document open. It has no other CAD backend and no file-only path, so a folder of exported files will not drive it. When Fusion is not connected, the skill reports exactly what is needed instead of running in a degraded mode. The plugin's README says eleven of its twelve skills still work without connectors, running from scheduled exports such as a folder of CSVs, but design-space-explore depends on a live Fusion connection.